Daniel runs product marketing for a travel booking site and has to brief his leadership on three rivals. He wants to know which market-watching services can plug into the assistant that his product team is trying.

The team is trying Anthropic's product-management plugin from the knowledge-work-plugins repository, which can research competitors and generate briefs. Its files refer to such services with the placeholder `~~competitive intelligence`, meaning whichever tool the user connects in that category. The plugin includes an MCP server, a connector to an outside tool, for Similarweb. Crayon and Klue are given as other options.

If Daniel's company uses Similarweb, the included server matches. With Crayon or Klue, he would connect an MCP server for that product instead. The plugin's workflows name categories rather than products, and any MCP server in the category works.